`toolSearchEnabled` is a key added for third-party (3P) deployments in Claude Desktop v1.21459.0 (2026-07-14). When it is enabled, Code and Cowork sessions load MCP tool schemas on demand instead of placing every schema in context up front. This helps when many configured tools would otherwise crowd the context window. The key requires an inference endpoint that forwards `anthropic-beta` request headers.